`ant auth print-credentials --profile admin --access-token` outputs the access token of the `admin` profile in Claude's `ant` CLI, and it fetches a fresh token when the previous one has expired. That makes it useful for recovery. The copy exported to `ANTHROPIC_AUTH_TOKEN` is short-lived and is never renewed inside the variable, so requests eventually return 401. Run the export again as the first fix. Should the 401s persist, repeat whichever `ant auth login` command you originally used, and then export once more.

```bash
export ANTHROPIC_AUTH_TOKEN=$(ant auth print-credentials \
  --profile admin --access-token)
```